**House style for publishing Claude API eval results**

These rules apply to any internal write-up that compares variants, meaning alternative models, prompts or configurations run on the same cases.

**Tables.** Give each variant one line that holds quality, cost and latency together. State absolute numbers before any ratio or percentage change. A reader should see the quality-vs-cost and quality-vs-latency trade-offs in the table without having to infer them.

**The word "tokens".** Use it only for counts taken from the `usage` block of the API response and stored per row as input, output, cache-read and cache-write tokens. A figure derived from string length may not be published as a token count. Such estimates miss by enough to name the wrong variant as the cheaper one.

**The word "cost".** It means a row's recorded tokens priced for the model that row really used, with cache rates applied. One assumed rate across all rows is not allowed, and cache-read prices differ by model. When an LLM judge scores the outputs, its spending is recorded under `judge_model` and `judge_usage` and reported apart from the variant's cost. Folded in, it would conceal or shrink the gap being measured.

**The word "latency".** It means the duration of the final successful request. Four things stay out of it:

- client-side retries
- backoff sleeps
- local queueing behind a semaphore
- post-processing

A write-up that needs the end-to-end figure labels it "total wall-clock" and gives it a separate column.

**Example of an edit.** "B is 20% cheaper" becomes a table line for A and a line for B, each showing pass rate, cost and latency as plain values.